A product dashboard can fail on tablets in several ways at once: the sidebar shoves the main content off-screen, the navigation sits on top of content, and the cards fail to reflow. One way through such a case runs in four stages. The existing layouts are audited first, targeted fixes are implemented second, the fixes are verified third, and testing across viewport ranges comes last. Anthropic used this example dashboard and this sequence to show how Claude Code handles a refactor in "Build responsive web layouts", published October 10, 2025.